# Decision guide: what to send for each tool call event in Claude Managed Agents

A client following a Claude Managed Agents session sees tool calls as events. Two questions settle the response: which kind of tool was called, and what the event's `evaluated_permission` says. This guide assumes the TypeScript SDK, where replies go through `client.beta.sessions.events.send`.

**The event is `agent.custom_tool_use`.** A custom tool is executed on the client side. The event supplies `name`, `input` and one of three permission values.

| `evaluated_permission` | Run the tool? | What the client sends |
|---|---|---|
| `allow` | Yes, straight away, with `event.name` and `event.input` | `user.custom_tool_result` with `custom_tool_use_id: event.id` |
| `ask` | Only after approval | `user.tool_confirmation`, then a result if approved |
| `deny` | No | Nothing, because the server answers the call |

The `deny` row needs no code at all, so a `switch` on the permission can have just two cases.

**The event is `agent.tool_use` or `agent.mcp_tool_use`.** These are calls to built-in tools and MCP tools. One marked `ask` is paused for your decision, and a loop that matches only `agent.custom_tool_use` never answers it. If your agent has such tools, add this branch to the `switch (event.type)`:

```typescript
case "agent.tool_use":
case "agent.mcp_tool_use":
  if (event.evaluated_permission === "ask") {
    await client.beta.sessions.events.send(session.id, {
      events: [{
        type: "user.tool_confirmation",
        tool_use_id: event.id,
        result: (await approve(event)) ? "allow" : "deny",
      }],
    });
  }
  break;
```

You write `approve()`: it can ask a person or apply a rule of your own. When nobody is watching the run, it should answer deny.